**Selecting a value for Operator service account**

**Operator service account** appears on the **Client authentication** tab of a Linked billing OAuth app in the Claude Console. It names the non-human account that bills the app's linked customers. To fill it in, select the service account and click **Save**; like every setup step in this Claude Platform beta, it takes the Admin role. Choose an account that no other app already uses as its operator, because each app requires one of its own.